An invoice needs paying, a billing method needs changing, and the team needs more seats. On a Claude Team or Enterprise plan, the first two jobs can go to either an Owner or the Primary Owner, but not to an Admin or a User. The third job has exactly one eligible role: new seats are provisioned by the Primary Owner.